**Dropping the slicing script from a museum cataloguing tool**

A museum's developer wrote a script that cuts decades of accession records into small pieces, and a separate step that has volunteers describe photographs of artifacts in words. Both exist because he assumed a model could take neither much material nor pictures.

Claude Sonnet 5 (`claude-sonnet-5`, a legacy model that is still available) removes both assumptions. Its context window holds 1M tokens, and it accepts images alongside text as input, so the records and the photographs can go into the same request.

Two limits shape the reply. The model produces text only, so it can draft a catalogue entry but cannot return a picture. And on the synchronous Messages API a response is capped at 128K output tokens, far less than the window, so he asks for entries in portions that fit under that cap.